**Meko: Shared Context for Hybrid Teams**

Meko is a plugin listed in the Claude marketplace under the tagline "Shared context for agents that work and learn together." Its listing describes it as a data-persistence cloud platform for hybrid teams, which are teams made up of both AI agents and humans.

The central idea in Meko is shared context. The term covers three kinds of material: agent memory, conversations and knowledge base documents. Meko provides one place to keep all three, and what is stored there can be shared across agents and harnesses. According to Meko, users do not have to stitch these pieces together themselves, because that work has already been done behind the scenes. The listing says the platform works out of the box with natural language and adds, "No knowledge of SQL required."

Material enters Meko's store in two ways that the listing spells out. The first is through conversations. Meko saves AI conversations and extracts facts from them into searchable memory. The stated purpose is to avoid repeated effort: work from an earlier session does not have to be reprocessed from all the individual pieces of data.

The second way is through documents. A user uploads files into a knowledge base that is hosted for them, and Meko says this removes the need to write complex data pre-processing pipelines.

These two paths account for all three parts of shared context. Saved conversations are one part, the memory extracted from them is another, and uploaded knowledge base documents are the third.